The same dependency list triggers different license obligations depending on whether code runs as SaaS, ships as a distributed binary, stays internal or is embedded. For that reason the deployment model has to be settled before obligations are classified. The team's practice profile, kept at `~/.claude/plugins/config/claude-for-legal/ip-legal/CLAUDE.md`, and any open source policy also have to be loaded. Both conditions appear on the pre-delivery quality checklist of `/ip-legal:oss-review`, a skill in the ip-legal plugin of Anthropic's claude-for-legal repository.